**Blocking Opus subagents with a permission rule**

Blocking subagents that run on Opus is possible in Claude Code with the permission rule `Agent(model:opus)`. The rule names a tool (`Agent`), one of that tool's input parameters (`model`) and a value (`opus`). Matching on input parameters in this way, including with a `*` wildcard, became available in Claude Code 2.1.178 through the general syntax `Tool(param:value)`.